After an admin credential turns up in a shared chat channel, a grocery-delivery developer searches Claude's event log for what it did to the organization. She filters on `compliance_api_accessed`, matches the key's `api_key_id`, and sees none of its management calls.

That search covers the wrong set. In the Compliance API Activity Feed, an Admin API key's calls to the Admin API are recorded under other activity types. She should query `GET /v1/compliance/activities` without the `activity_types[]=compliance_api_accessed` filter, then select by actor in her own code. In Python, with `activities` holding the returned objects:

```python
admin_calls = [
    a for a in activities
    if a["actor"]["type"] == "admin_api_key_actor"
    and a["actor"]["admin_api_key_id"] == leaked_admin_key_id
]
```

The value of `leaked_admin_key_id` needs care: the key's `admin_api_key_id` has a different prefix from its `api_key_id`, so reusing the earlier ID will not match. The leaked key itself should be deleted immediately.